`RoleDigest` is part of the CloudFormation command that the **Connect storage** dialog gives you for Enterprise Frontier Safeguards (beta) on Amazon S3, and changing it can make **Test setup** unable to assume the verify role. If the successful stack's **Created time** matches when you first deployed for this bucket, clean up in order:

1. Delete the stack; its bucket and KMS key stay behind.
2. Delete that unused bucket, and any failed stack with the name in the dialog's command.
3. Run the dialog's command with the dialog's file.